Retrieving Vermont's Medicaid supplements takes two methods. Incapsula returns 403 on dvha.vermont.gov, so those PDFs require a browser, while the ones on vtmedicaid.com download through curl. Together the two hosts carry roughly 25 DVHA supplement PDFs, none of which is a standalone Physician or Lab manual; HCBS (home- and community-based services) waivers are handled under DAIL. These notes fill the Vermont row of `STATES.md`, the scrape checklist belonging to the fraud-detection skill in Anthropic's `anthropics/healthcare` repository.